Weeks after an intern left a community theater, a ticket-sales digest that he had scheduled keeps arriving every Monday. The volunteer who handles IT removed all of the intern's Google Cloud roles on his last day and expected the digest to end with them.

The digest comes from a Managed Agents deployment, which starts scheduled runs, on Claude Models on Google Cloud (Anthropic managed), the Anthropic-operated Claude API reached through a Google Cloud project. The platform checks access when a deployment is created. It doesn't re-check the creator's access on each scheduled run, so revoking the intern's roles changed nothing.

To stop the deployment, the volunteer pauses it or archives it. A session that is already running is handled separately: it needs a `user.interrupt` event sent by itself, and it can be archived or deleted after it becomes `idle`.